A security engineer at a logistics firm has inherited three piles of records: some from hosted agents, some from direct API calls and some from an in-house agent built on an SDK. Reading them all by hand to spot risky behavior is not realistic, and he needs findings he can verify.

"Review your agents' sessions for security issues with Claude" (Claude Cookbook, October 2026) builds a review system for finished agent sessions. It accepts Claude Managed Agents sessions, Messages API logs or Claude Agent SDK logs and turns them into transcripts. Code flags what looks off, and Claude reviews each session in a Managed Agents dynamic workflow. The result is a ranked report with quoted evidence, so the engineer can work in ranked order and check each finding against the quoted text.